**The unit of classification is the offering**

Promptable/non-promptable classification attaches to each offering inside a product, so a product that uses Claude in several ways is classified piece by piece. Promptable means that your customers give open-ended instructions and get open-ended output; non-promptable means that one side or both is reliably limited. In a product containing a fixed recap and an open chat, the recap is non-promptable and the chat is promptable. The recap's status has no effect on the chat's.